A school's attendance helper was given a custom lookup function through the Claude API. In testing, a teacher asks about absences, and the response holds a function name and some JSON instead of an answer. The developer suspects a bug.

This is how Claude calls a user-defined tool. The response contains a `tool_use` block with the tool name and a JSON object of arguments, and the next move belongs to the application.

Her code extracts the arguments, for example a class and a date, and runs the operation. Here that is a database query, though it could equally be an HTTP call or a file write. She then sends the output back in a `tool_result` block on the next request, and Claude continues the conversation with the attendance data in hand.